**Q: Syntax for calling draft-response in Anthropic's customer-support plugin?**

Type the slash command followed by a description of what is going on with the customer. The usage line is:

```
/draft-response <context about the customer question, issue, or request>
```

The skill declares its argument hint as `<situation description>`, so the argument is a plain account of the situation. One of the usage examples that ships with the skill covers turning down a request:

```
/draft-response Responding to a feature request we won't be building
```

Another names the customer and the question being asked:

```
/draft-response Acme Corp is asking when the new dashboard feature will ship
```